**Old habit: I wrap nudges in reminder tags and regex them out of past user turns to keep history tidy. Still fine?**

Not with Claude API preserved thinking, which needs the history before a replayed `thinking` block unchanged. Removing an injected text block on the next request, or adding one after the fact, is diagnosed as `reminder_stripped`, `history_block_stripped` or `block_inserted`.

Send the nudge as a turn-scoped system message with `clear_at: "next_user_message"`, a beta feature, appended after the tool results. Without the beta, put a text block after the `tool_result` blocks. Either way, every earlier copy stays in place, so delete the regex. On Claude Sonnet 5.5, don't send either form after every tool result.